**Q: I'm new to the Zoom plugin in Anthropic's knowledge-work-plugins repository. Does it have a list of the Zoom Contact Center endpoints, and where does that list come from?**

It does. The Zoom plugin, found at `partner-built/zoom-plugin` in the `anthropics/knowledge-work-plugins` GitHub repository, includes an endpoint inventory for the Zoom Contact Center API. Its methods and paths are generated from the official Zoom API Hub OpenAPI document, and the base URL is `https://api.zoom.us/v2`.

Operations are grouped by tag, meaning a product area. The Skills tag has 11 operations, SMS has 1, Teams has 14, Users has 22 and Variables has 13. Scope names are defined per operation, so check the API Hub operation page for the exact scopes before implementing a call.